The very first request, sent before any refusal, already carries two settings in Anthropic's Python example of recovering a refused Claude request with a credit: `cache_control={"type": "ephemeral"}` and `betas=["fallback-credit-2026-07-01"]`. Each retry repeats them. The token is the part that is sometimes missing, since the original call has none and the last-resort retry gives it up. Writing `fallback_credit_token=token or anthropic.omit` covers both situations in a single function. All of these fallback credit calls use the SDK's beta method, `client.beta.messages.create`.